**Q:** Our CTO assumes that anything in the Claude Console is generally available. Does that hold for the OAuth feature that lets customers link their own Claude organization and pay for requests?

**A:** It doesn't. Claude Platform OAuth is a Beta Service, and that status covers linked billing and the tools for managing linked customers. It is prerelease software, provided under the Service Specific Terms and under your agreement with Anthropic, such as the Commercial Terms of Service. Two practical points follow for your CTO. Endpoints, parameters and behavior can all change while the beta runs, so code written today may need updating. Anthropic also warns that the service might not be suitable for production use.